A systems administrator has a Claude Code plugin settings file that begins with a block of options fenced by two lines of three dashes, followed by notes. In a shell script, he wants just the options, without the dash lines themselves.

That block is YAML frontmatter, and the plugin-settings skill in Anthropic's plugin-dev toolkit extracts it from a `.claude/plugin-name.local.md` file with one `sed` command:

```bash
FRONTMATTER=$(sed -n '/^---$/,/^---$/{ /^---$/d; p; }' "$FILE")
```

The range `/^---$/,/^---$/` selects the lines from one `---` marker to the next. Inside that range, `/^---$/d` deletes the marker lines and `p` prints what remains. Here `$FILE` holds the path of the settings file, such as `.claude/my-plugin.local.md`. The variable `FRONTMATTER` then contains lines like `enabled: true` and `max_retries: 3`, from which individual fields can be read.